Version 1.0.0 was the floor recommended for scvi-tools as of late 2024, alongside 1.9.0 for scanpy, 0.9.0 for anndata and 2.0.0 for torch. Expressed as requirements, these read `scvi-tools>=1.0.0`, `scanpy>=1.9.0`, `anndata>=0.9.0` and `torch>=2.0.0`, so any release at or above each number met the recommendation. The figures come from the scvi-tools troubleshooting guide that Anthropic includes in its bio-research plugin, and they carry that late 2024 date.